An engineering lead at a logistics company emails a security-review prompt to forty developers and asks each to save it locally. Half of them edit their copy, and the reviews stop matching.

Managed subagents in Claude Code fit this case. A subagent is a specialized AI assistant with its own context window, system prompt and tool access, and a managed one is deployed by an organization administrator for the whole organization. The administrator places a markdown file in `.claude/agents/` inside the managed settings directory, with the same frontmatter format that project and user subagents use:

```markdown
---
name: security-reviewer
description: Reviews code changes for security problems
tools: Read, Grep, Glob
---

You are a security reviewer. Report each problem you find.
```

If a developer keeps a subagent also named `security-reviewer` in a project's `.claude/agents/` or in `~/.claude/agents/`, the managed definition takes precedence and is the one Claude Code uses.